Before a quarterly planning session, Ingrid, an engineering manager, wants to rely on Claude in her team's Slack channel. Someone added it a while ago, but she hasn't seen it used and doesn't know whether it responds or which systems it can get to. She would rather find out today than in front of the team.

One message answers both questions in Claude Tag, which is Claude working in a Slack workspace. In any channel Claude has been added to, Ingrid sends this from the Slack message box:

```text
@Claude what can you access from this channel?
```

A reply means Claude is running in that channel, and the content of the answer tells her what it can reach. An admin sets what Claude can reach for each channel, so she should ask in the channel she plans to use.